A game developer runs Claude Code inside his code editor and wants to text it from the couch, yet nothing arrives. He suspects macOS is blocking the message history.

The `/imessage:configure` skill in the iMessage plugin (`imessage@claude-plugins-official`) tests exactly that by running:

```
ls ~/Library/Messages/chat.db
```

If the command fails with "Operation not permitted", Full Disk Access has not been granted. Full Disk Access is the macOS permission the iMessage server needs, and without it the server can't read `chat.db`, the Messages database.

The fix is under System Settings → Privacy & Security → Full Disk Access. The permission goes to the terminal, or to the IDE if that is where Claude Code runs. Since this developer works in his editor, the IDE is the app he adds.